Two sessions point at the same agent ID yet behave according to different system prompts. In Claude Managed Agents (beta) this is normal when the agent was changed between their creation. The earlier session stays on the version it began with, and the later one, if it pins no version, runs the newer version. The ID remains stable throughout because changes are stored as versions beneath it. A new version appears each time `agents.update()` actually changes the agent.